A home repair app lets people describe a problem with typed text, a photo, a voice note or an attached manual. All four go into the user message through the OpenAI SDK. In a trial with Claude, text and photos work, while voice notes and attachments return a 400 error.

That matches how the OpenAI SDK compatibility layer, which lets OpenAI client code call the Claude API, treats `user` messages. String content, `text` parts and the `url` of an `image_url` part are fully supported. The image's `detail` sub-field and the message's `name` are ignored. Parts of type `input_audio` or `file` cause the 400 error, because audio and file inputs are unsupported there.

The developer strips those two part types from trial requests. For PDF manuals, the native Claude API offers PDF processing.